Planning a maintenance sprint for a pet-adoption matching site, a tech lead has two tickets: one bumps the first number of the Claude library's version, the other bumps only the second. She needs to estimate each.

For the Anthropic Python SDK, the two do different things. The major upgrade is what moves the site to a new Claude API version, because each major version sends requests with the API version current at its release; 2.0.0 is the first with `2026-10-21`, and Anthropic's guide "Migrating to API version 2026-10-21" explains that step. The minor upgrade isn't the route to a new API version, but it isn't guaranteed harmless either. Although the package generally follows SemVer (semantic versioning), a minor release may include backward-incompatible changes that affect only static types, touch undocumented internals, or aren't expected to affect most users. Both tickets get testing time; the major one also gets migration time.